**Intercepting a typed command before Claude sees it**

Commands that a user types, and prompts from MCP (Model Context Protocol), expand into a prompt on their way to Claude. A TypeScript application on the Claude Agent SDK can run a hook callback at that point, either to stop a command from being invoked directly or to supply more context for a typed skill. The event is `UserPromptExpansion`. It misses skills that Claude invokes on its own, and the Python SDK doesn't include it.